# Troubleshooting a manual Resumable Messages integration

These checks cover applications that resume paused turns themselves with Resumable Messages, a beta feature of the Claude API in which a resumption token continues a long response.

**Is the feature turned on?** The first request needs the `resumption-2026-10-08` beta header and `"resumption": {"type": "enabled"}`, without a token. In Python's `client.beta.messages.stream(...)`, these are `betas=["resumption-2026-10-08"]` and `resumption={"type": "enabled"}`.

**Does the client give up before the response arrives?** A limit on total request time should be set to the server timeout or above. The same holds when the SDK resumes automatically.

**Are the credentials right for the platform?** Claude API requests can use the access token from an interactive CLI sign-in or another supported credential. Requests on a cloud platform use that platform's credentials. Some of the cloud platform rules for this feature guard against losing a token or paying more.

**Did a partial block end up in `content`?** Requests should be streamed. Code that builds the response from stream events has to drop any block whose close is marked `incomplete: true`. With the SDK, reading the final message (`stream.get_final_message()` in Python) gives the fields of a non-streamed response.

**Was a tool result added during a resume?** A complete `tool_use` block from a paused turn is returned alone, with no `tool_result`.

**Is the container ID missing?** If any response of the turn included a `container`, its ID travels with the token in the resuming request.